Half a bedtime story appears in a children's reading app, then nothing more. The developer checks the failure handler for the Claude Messages API stream and finds that it never ran, so the fragment was saved to the family's library as a complete tale.

One possible cause is a streaming refusal, in which a safety classifier stops a response for a possible policy violation. Such a refusal sends no error event. The stream closes in the normal way, and the only sign is the stop reason, which comes at the very end.

The handler should read `stop_reason` from the `message_delta` event once the stream ends, before saving anything. A value of `"refusal"` means the fragment gets discarded and replaced with a message, and the declined turn gets dropped from the conversation history.